**Q: What should we open so that artifact previews, connector icons, and spellcheck work in Claude Desktop behind our corporate firewall?**

These count as non-essential services in Claude Desktop on third-party (3P). While `disableNonessentialServices` is `false`, allow these hosts on the perimeter firewall:

* **Connector and site icons:** `www.google.com` and `*.gstatic.com`
* **Artifact preview iframe:** `www.claudeusercontent.com`
* **Artifact preview asset CDNs:** `cdnjs.cloudflare.com`, `fonts.googleapis.com`, and `cdn.jsdelivr.net`
* **Spellcheck dictionary download, on Linux:** `redirector.gvt1.com`, plus `*.gvt1.com` for the targets that the download redirects to

MCP App widgets fall under the same setting and need `*.claudemcpcontent.com` and `assets.claude.ai`.